**Python SDK, Claude Managed Agents: safe update vs. forced update. What do the two calls look like?**

The difference is whether you pass `version`. Include it and the update lands only if the agent is still at that version; otherwise you get a 409 error. Drop it and the update applies whatever the current version is.

```python
# Conditional
updated_agent = client.beta.agents.update(
    agent.id,
    version=agent.version,
    system="You are a helpful coding agent. Always write tests.",
)
print(f"New version: {updated_agent.version}")

# Unconditional
unconditional_agent = client.beta.agents.update(
    agent.id,
    description="Writes and reviews code.",
)
print(f"New version: {unconditional_agent.version}")
```

Either call returns the agent, whose `version` attribute holds the new version number. The `client.beta` prefix reflects that Managed Agents is in beta.